**Q: I'm trying out the TRES Finance plugin for Claude Code. If the first row of my wallet list is broken, does the upload skill stop there?**

No. Step OC-4 of the plugin's `tres-wallets-upload` skill, the validation step in its on-chain flow, tells Claude to run all of the checks and collect errors per row without aborting early. A bad first row therefore doesn't hide problems further down.

Three fields are required on every wallet. `name` must be a non-empty string. `identifier`, the wallet's address, must also be a non-empty string. `parentPlatform`, the network, must be a valid value of the `ParentPlatform` enum, taken from the live TRES schema rather than a hardcoded list. The skill fetches that enum through the TRES MCP:

```graphql
introspect("ParentPlatform")
```